**Questions and Answers on Adopting the OpenText SDP Plugin**

*Is OpenText SDP the official server for OpenText delivery products?*

According to its Claude marketplace listing, yes. The listing calls OpenText SDP the official Model Context Protocol (MCP) server for OpenText delivery products.

*Does a local proxy have to be installed?*

No proxy is needed. The listing says that the server is embedded directly inside the product, and that it requires neither a local proxy nor an additional process.

*How does the server authenticate?*

Two methods are available. The OpenText SDP MCP server accepts OAuth 2.1, and it also accepts API access keys.

*What governs the actions taken through the server?*

The listing answers this in the same sentence that names the authentication methods: "Authentication uses OAuth 2.1 or API access keys, so every action respects the user's existing workspace permissions." The permissions that apply are the ones the user already has in the workspace.

*Which tools does the plugin provide?*

There are nine, given here in alphabetical order:

1. `add_comment`
2. `create_entity`
3. `get_entities`
4. `get_entity`
5. `get_entity_field_metadata`
6. `get_entity_labels`
7. `get_entity_type_metadata`
8. `get_entity_types`
9. `update_entity`

*Does the permissions statement cover tools such as `create_entity` and `update_entity`?*

The listing's wording is "every action", with no exception for any tool. On that wording, the user's existing workspace permissions apply to a call to `create_entity` or `update_entity` just as they apply to a call to `get_entity`.